Priya maintains a Node service that calls Claude through the Anthropic TypeScript SDK (anthropic-sdk-typescript). Her team describes its data shapes with a validation library, yet she keeps a second, hand-written copy of each shape for Claude's replies and tool inputs. The two copies drift apart.

The release to check against is version 0.121.0, dated 2026-08-26. It added support for Standard Schema in the SDK's helpers for structured outputs and for tools. If her schemas follow Standard Schema, 0.121.0 is the version where those helpers began to support them, so she should compare it with the version her project has pinned.

Version 0.121.0 brought two more additions: the `updates` thinking display mode, which shipped as a beta, and support for Organization API endpoints. The Organization API endpoints were later declared generally available in version 0.130.0 on 2026-09-30.